**Where an account-dependent skill goes**

When what a skill says has to change with a customer's organization, role, or settings in your service, and you publish both a Claude Code plugin and a Model Context Protocol (MCP) server, serve it from the server as an MCP skill. If every user should read exactly the same skill, package it as a plugin skill instead. That second choice has a cost: connecting to your MCP server alone doesn't deliver a plugin skill, so those users need your plugin as well.